When users' audio or video changes in a Zoom Video SDK session on Windows, the application is given the matching helper object together with a list of users. For audio status and active audio, the helper is an `IZoomVideoSDKAudioHelper*` and the methods are `onUserAudioStatusChanged` and `onUserActiveAudioChanged`. For video status and spotlight video, it is an `IZoomVideoSDKVideoHelper*`, delivered by `onUserVideoStatusChanged` and `onSpotlightVideoChanged`. The four belong to the C++ callback interface `IZoomVideoSDKDelegate`, as documented by the partner-built Zoom plugin in Anthropic's knowledge-work-plugins repository.

```cpp
virtual void onUserAudioStatusChanged(IZoomVideoSDKAudioHelper* pAudioHelper,
                                     IVideoSDKVector<IZoomVideoSDKUser*>* userList) = 0;
virtual void onUserActiveAudioChanged(IZoomVideoSDKAudioHelper* pAudioHelper,
                                     IVideoSDKVector<IZoomVideoSDKUser*>* list) = 0;
virtual void onUserVideoStatusChanged(IZoomVideoSDKVideoHelper* pVideoHelper,
                                     IVideoSDKVector<IZoomVideoSDKUser*>* userList) = 0;
virtual void onSpotlightVideoChanged(IZoomVideoSDKVideoHelper* pVideoHelper,
                                    IVideoSDKVector<IZoomVideoSDKUser*>* userList) = 0;
```